# Worked example: three entries at the Claude Code prompt

A developer running Claude Code v2.1.236 or later types three commands in one session. What happens on `Enter` depends on the state of the `/` command menu at that moment.

**First entry: a missing hyphen.** She wants `/add-dir` but types it as one word.

```
/adddir
```

The menu highlights `/add-dir`. Matching in v2.1.236 or later disregards `-`, along with `:` and `_`, so the omitted hyphen costs nothing. She presses `Enter`, which runs whichever suggestion is highlighted, and `/add-dir` runs.

**Second entry: swapped letters.** Intending to summarize a long conversation with `/compact`, she mistypes the name.

```
/comapct
```

This is a typo, so no row is highlighted. Claude Code keeps close matches on screen, but it doesn't choose among them. Pressing `Enter` now would send `/comapct` unchanged and produce "Unknown command". Her options are to select a listed match with `Tab` or the arrow keys, or to retype the name.

**Third entry: a command the menu doesn't offer.** She needs `/heapdump` and can't find it by browsing. It belongs to a small group of commands that are available but deliberately hidden from the menu. She types every letter.

```
/heapdump
```

With the full name entered, Claude Code lists the command, and submitting that name runs it.

| Typed | Menu behavior | Result of `Enter` |
|---|---|---|
| `/adddir` | `/add-dir` highlighted | Runs `/add-dir` |
| `/comapct` | Nothing highlighted | "Unknown command" |
| `/heapdump` | Listed once the name is complete | Runs `/heapdump` |